Billing for Claude Code self-hosted environments follows the same rule as billing for Anthropic-hosted environments. A session that executes on infrastructure the organization operates consumes the organization's Claude Code usage the same way a session on Anthropic's infrastructure does. Self-hosted environments are in public beta for Team and Enterprise organizations and are off by default.